Eager to finish moving an async dog-grooming scheduler to `anthropic` 1.x, a developer put `await` in front of everything the raw Claude response offers, including the header lookup and the status code. Only the body reads should have it.

In the `anthropic` Python SDK 1.x, an async `.with_raw_response` call yields an `AsyncAPIResponse`. Methods that read the body are coroutines, while metadata stays in plain attributes:

```python
raw = await client.messages.with_raw_response.create(...)
print(raw.headers["request-id"], await raw.text())
message = await raw.parse()
```

The header is read directly with `raw.headers["request-id"]`, and `text()` and `parse()` are awaited. Besides `.headers`, the attributes that are never awaited are `.status_code`, `.url`, `.request_id`, `.retries_taken`, `.http_response` and `.elapsed`, all unchanged from 0.x.